Growth in annual recurring revenue (ARR) and net retention are the focus when modeling a high-growth technology or software-as-a-service company. Such a business is modeled by product line and geography, with attention to heavy spending on R&D and on sales and marketing (S&M), to the timeline for reaching profitability, and to unit economics in the form of lifetime value versus customer acquisition cost (LTV/CAC). This guidance is the High-Growth Tech/SaaS entry in Task 2 of the initiating-coverage skill, in Anthropic's GitHub repository anthropics/financial-services.